**One snapshot with tokens, cost, time and tool counts**

Logging a Claude Managed Agents (beta) session's running totals takes a single event. It reports token totals, the cost at public list rates (`list_cost`), running time (`active_seconds`), and the `budget` if one is set. Server tool activity appears under `server_tool_use`: `web_search_requests` adds to list cost with every request, whereas `web_fetch_requests` stays at `0` since fetches are unmetered and carry no per-request charge. All figures are cumulative, and the event is named `session.usage`.